# Troubleshooting: Claude Tag isn't following my instructions

These entries cover custom instructions, the standing guidance set for all of Slack, a workspace or a channel in Claude Tag (Claude in Slack).

**The text I typed in admin settings had no effect.** The field doesn't save while you type. Open the scope's page on the **Channels** tab, go to **General**, and check **Slack instructions**, **Workspace instructions** or **Channel instructions**. Save with the bar that appears beneath the field.

**I saved, but Claude still follows the old wording.** A new instruction applies to sessions started after the save. A thread that is already running keeps the old text, while every new thread reads the new text right away. At the channel's top level, Claude picks up the change on the next channel message, when it replaces the channel's session. To see what a session is reading, start a new thread and ask Claude to repeat its admin instructions.

**My include directive pulled nothing in.** The field is plain text and is inserted as written. It has no include or template syntax, so this is passed through literally:

```text
{{include:...}}
```

If the goal was to supply a repository's `CLAUDE.md`, grant the repository and name it in the request. The file loads after the clone completes.

**Claude ignores my claude.ai Project.** Projects don't apply in Slack. Claude Tag reads neither a Project's instructions nor its knowledge, and a channel can't be pointed at a Project. Standing guidance for the channel belongs in its custom instructions.